Dev runs a study group whose members each add an agent to their copy of the anthropics/agent-sdk-workshop repository. Every write-up arrives in a different shape: one is a wall of prose, another is only a command, and none can be compared side by side.

The agent README template in the repository's `extend/_template` folder gives them a shared outline. After the title and the one-sentence description, it has four headings in this order:

1. "The scenario" covers the mock data and the situation the agent handles.
2. "How to run" gives the command that starts the agent.
3. "What to tinker with" lists experiments and test prompts.
4. "The edge case to watch" describes where the obvious move is wrong.

Dev asks each member to keep those four headings and fill them in, so a reader finds the same information in the same place for every agent.